Diego works in game development, and the hook script he wrote for a Claude Code plugin reads environment variables that point to the project and to the plugin. He wants to try it outside Claude Code without setting those variables by hand, and he wants to know how long it takes to run.

`test-hook.sh`, from the hook-development skill of the plugin-dev toolkit in anthropics/claude-plugins-official, covers both needs. When it runs a hook it sets up the environment variables `CLAUDE_PROJECT_DIR` and `CLAUDE_PLUGIN_ROOT`. It also measures execution time, validates the output JSON, shows exit codes together with their meanings, and captures environment file output.

Diego passes it his script and a sample input file:

```bash
./test-hook.sh my-hook.sh test-input.json
```

One run tells him the duration, the exit code and whether his JSON output is valid.